**We haven't authored any skills ourselves. Does that make the Skills section of the agent builder useless to us?**

No. In the Claude Console's builder for Claude Managed Agents (beta), the **Skills** field accepts two kinds of skill: Anthropic skills and custom skills. You attach them from your organization's library. A team with nothing custom written is not shut out, because Anthropic skills are the other kind that the field takes. If you write custom skills later and they are in your organization's library, you attach them to an agent through the same field. Skills is one of four field groups, next to Model and system prompt, MCP servers, and Tools.